# Operator briefing: what the OpenShell demo leaves to you

Anyone running the NVIDIA OpenShell demo from anthropics/claude-quickstarts, which puts each Claude Managed Agents session in its own sandbox, inherits several jobs.

**Resource limits.** Sandboxes have no CPU, memory or disk limit by default. Put `--cpu` and `--memory` in `SANDBOX_CREATE_ARGS`, which adds flags to `openshell sandbox create`. On rootless Docker without cgroup delegation, both flags are accepted and neither is enforced.

**Cleanup.** Nothing removes stopped sandboxes automatically. One case does end in deletion: the agent shares a user with the process holding the sandbox open, and if that process is killed the sandbox enters `Error`, after which the host script `on-work.sh` deletes it along with `/workspace`.

**Image contents.** The image is `debian:12-slim` with `ant` 2.0.0 (pinned by `ARG ANT_VERSION` and verified against a pinned SHA-256), `rg`, `git`, `curl`, `jq`, a non-root user and `/workspace`. It has no entrypoint because OpenShell ignores it. Anything else an agent needs must be added. The agent file pins `agent_toolset_20260401` and leaves `web_fetch` and `web_search` off.

**Skills.** They do not load, because the policy has no route for the skills API. The worker logs the failed download and proceeds. A new route may not help, since the `docker-memory/` demo found that this API refuses the session token, so the README recommends baking skill files into the image.

**Credentials.** The environment key stays on the host and can claim any session queued to the environment and act as its worker. The org credential (`ant auth login` or `ANTHROPIC_API_KEY`) runs `ant apply` and creates sessions, and `start.sh` removes it from the poller's environment. A sandbox holds only a token issued for its own session.